When a termination memo's citations come from training knowledge because no legal research connector was available, four topics should be spot-checked first: final-pay timing, the group-versus-individual distinctions under the federal OWBPA, state-specific NDA and non-disparagement rules (CA SB 331 is one example), and NLRB positions (McLaren Macomb is one example). These are the topics that `/termination-review`, a skill in the employment-legal plugin of Anthropic's claude-for-legal repository, identifies as the highest-fabrication areas in termination-law memos.